`anthropic-version` and `anthropic-workspace-id` are the two headers listed for the Claude API's Delete Skill endpoint, `DELETE /v1/skills/{skill_id}`. Each one takes a string value, and each one is optional. A curl request for Claude Platform on AWS can carry both of them, written like this:

```bash
-H 'anthropic-version: 2026-10-21' \
-H "anthropic-workspace-id: $ANTHROPIC_AWS_WORKSPACE_ID"
```